Start, Build and Scale, three Claude API usage tiers, each carry a monthly spend cap, which is the maximum an organization can spend on the API per calendar month:

| Usage tier | Monthly spend cap |
| --- | --- |
| Start | $500 USD |
| Build | $1,000 USD |
| Scale | $200,000 USD |

The Custom tier is different: it has no monthly spend cap, and organizations on it arrange their limits with their account team.